**Briefing: the Zoom plugin's OAuth runbook on scopes and token lifetime**

**What the document is.** The OAuth 5-Minute Preflight Runbook belongs to the partner-built Zoom plugin for Claude. Its path is `partner-built/zoom-plugin/skills/oauth/RUNBOOK.md` in the GitHub repository anthropics/knowledge-work-plugins. Developers are meant to go through it ahead of any deep debugging, because it catches common Zoom OAuth failures quickly.

**How it relates to the skill.** The runbook describes itself as an operational convention that is recommended, and it states that it is not a required skill file. The agent-skill standard entrypoint is a different file, `SKILL.md`. For larger skill docs, `SKILL.md` is a navigation convention as well.

**What it says about scopes.** Scopes are the permissions that a Zoom app is given. Under its check for scope and app type alignment, the runbook asks for three things. The required scopes have to be added to the app. Any change to the scopes has to be followed by re-authorization. The app type has to support the behavior being requested.

**What it says about token lifetime.** The runbook puts the expiry of a Zoom access token at about 1 hour. An integration should be ready for a refresh to fail, and the prescribed handling is a fallback to re-authorization.

**Where the two checks meet.** Re-authorization shows up in both. It is the planned step after scopes change, and it is the recovery step after a failed refresh.